BlackRock, in a statement on Anthropic's Claude for Financial Advisors page, called its work with Anthropic "an important step in our broader effort to bring BlackRock's portfolio intelligence and asset allocation expertise to more advisors." The firm said it is making its institutional-quality portfolio analytics more accessible. According to BlackRock, this helps advisors scale their business, build better portfolios and spend more time focused on client relationships.